Sofia runs sales operations, and her reps tell her that the CRM records only part of each deal. The amounts and dates are there, but the reason a buyer hesitated was discussed in an email thread or a team chat and never copied over.

Connecting more tools to Claude addresses this gap. A CRM captures structured data, meaning fields such as deal size, stage and close date. Email and Slack contain more informal thinking and notes. When those sources are connected alongside the CRM, Claude can find and synthesize both structured and unstructured intelligence while preparing for a sales conversation. The CRM, such as HubSpot or Salesforce, remains the required connection for finding comparable deals, and Sofia adds email or Slack on top of it for extra context.